Sherman Act § 1, covering an agreement in restraint of trade, has five baseline elements in the element templates of the claim-chart skill in Anthropic's claude-for-legal repository. They are a contract, combination or conspiracy (concerted action between two or more independent economic actors); an unreasonable restraint of trade, shown through per se illegal categories or rule-of-reason analysis; an effect on interstate commerce; antitrust injury; and damages. The list is a baseline, and the jurisdiction's pattern instruction or the governing statute controls.